Freelance web developer Amara reaches Claude Code through Amazon Bedrock's Invoke API and wants to try Haiku 5.5 on a batch of small template edits. Every model name she has typed so far began with `us.anthropic.`, and she has been guessing at what the Haiku 5.5 equivalent might be.

She can stop guessing. To use Haiku 5.5 on the Invoke API, she passes its Anthropic model ID, `claude-haiku-5-5`, with the `--model` flag when she launches Claude Code:

```bash
claude --model claude-haiku-5-5
```

This applies to Claude Code v2.1.293 or later, so Amara should make sure her installation is at least that version first. Because `--model` selects the primary model, background tasks such as session title generation run on Haiku 5.5 in that session too.